Traffic, cost and performance across every service can be tracked in one consolidated view, according to MuleSoft's plugin listing in the Claude marketplace. The listing makes this claim for the MuleSoft MCP server, a Model Context Protocol server for governing an organization's APIs, agents, MCP servers and large language models. The key feature that provides this tracking is named Monitor.